# Capability table: OpenAI SDK compatibility layer beside the native Claude API

A developer whose code already uses an official OpenAI SDK has two routes to Claude. One is Anthropic's compatibility layer, a stable Claude API feature that takes a few code changes. The other is the native Claude API. The table sorts common needs between them.

| Need | Through the compatibility layer | What to do |
|---|---|---|
| Evaluate or compare Claude models | This is the layer's primary purpose | Use the layer |
| Chat Completions, `POST /v1/chat/completions` | Served | Use the layer |
| Responses API, `POST /v1/responses` | Not supported | Rewrite the call as Chat Completions |
| An `input_audio` content part | 400 error | Remove the part |
| A `file` content part | 400 error | Remove the part |
| Prompt caching | Not supported | Call the native Claude API |
| Full feature set: PDF processing, citations, thinking, prompt caching | Full access comes from the native API | Call the native Claude API |
| A long-term production integration | Not considered suitable for most use cases | Prefer the native Claude API |

The last row can surprise readers who see the stable label. Anthropic does intend the layer to keep working fully and to avoid breaking changes. Its priority, however, is the reliability and effectiveness of the native Claude API, and the layer is positioned as a testing tool.

Consider a benchmark of 200 items, some text-only and some with attached documents sent as `file` parts. The text-only items run through the layer as Chat Completions requests. The items with `file` parts fail with a 400 error, because the layer supports neither file nor audio inputs.